# Worked example: tracing a support problem with Chatbase analytics

Chatbase, a customer support platform that uses Claude, combines AI automation with analytics on support conversations. The company learned the value of this combination by being its own first customer. Its team found that AI could handle routine inquiries and could also surface insights about customer sentiment and product feedback.

Consider a support manager at a company that runs its support through Chatbase.

1. **Read the summary.** Founder Yasser Elsaid described what the analysis provides: "The AI can summarize exactly what customers want, what parts of the product they dislike, and how their sentiment changes over time."
2. **Spot the trend.** The manager sees that multiple customers are facing issues with the same specific integration.
3. **Drill down.** Opening the relevant tickets lets the manager work out the root cause without manually sifting through conversations.
4. **Put the analytics to wider use.** According to Anthropic's case study on Chatbase, product teams use the analytics to find improvement opportunities, and executives use them for data-driven decisions on customer experience.

People remain part of this picture. At the time of the case study, Chatbase was streamlining its human-in-the-loop approach, meaning human oversight of the AI's work, through simple one-click confirmations. It was also developing more sophisticated ways to evaluate and optimize AI interactions through its collaboration with Anthropic. Elsaid's stated view was that customers want to know a human is on the other side and can be reached if they need one.